The sample run in the Claude Cookbook recipe "Using Haiku as a sub-agent" (March 13, 2024) produced no graph. Claude Opus 5.5 was asked for an analysis of Apple's net sales plus matplotlib code in `<code>` tags, through this Python SDK call, where `messages` holds the prompt:

```python
response = client.messages.create(model="claude-opus-5-5", max_tokens=4096, messages=messages)
```

The reply stopped partway through a table of sales by product category, before any `<code>` block appeared. With nothing to extract, the final step printed "No matplotlib code found in the response."